For an esports stats bot, the designer wants each reply laid out in two parts: a collapsible "what was run" panel and the written verdict underneath. The developer has been asking Claude to restate its commands in prose so he can parse them out.

The response from the Claude API's code execution tool already has this structure. Its content interleaves `server_tool_use` blocks, which are the commands Claude ran, with their tool result blocks, and Claude's text follows them. The bot can walk the list in order and sort by block type. In the Python SDK, given a `response` from `client.messages.create(...)` that included the tool:

```python
for item in response.content:
    print(item.type)
```

Each `server_tool_use` block and its result, such as a `bash_code_execution_tool_result` block, go in the panel, and the text goes below. Printing `response.to_json()` shows the complete shape during development.